`cu-verify` is the name of the Docker container that the `verify` skill in Anthropic's claude-quickstarts computer-use-demo starts for end-to-end checks. It runs detached from an image tagged `computer-use-demo:verify`, built in the demo's directory, after any earlier container of that name has been removed. Its environment carries `ANTHROPIC_API_KEY`, `WIDTH=1024` and `HEIGHT=768`, and three ports are mapped from host to container.

```sh
docker build . -t computer-use-demo:verify
docker rm -f cu-verify 2>/dev/null
docker run -d --name cu-verify \
  -e ANTHROPIC_API_KEY=$ANTHROPIC_API_KEY -e WIDTH=1024 -e HEIGHT=768 \
  -p 18501:8501 -p 18080:8080 -p 16080:6080 computer-use-demo:verify
```